**Which parts of my setup actually need rewriting for a new model, and which can I ignore? It's a Managed Agents agent with a few skills.**

Three things deserve a review: the agent's system prompt, its skills, and the messages that you send. Work from the new model's prompting guide and draft changes to each one before you update the agent, then try those drafts on a copy of the agent.

You can leave `max_tokens`, `thinking` and the conversation history untouched. Claude Managed Agents (beta) manages all three, so a new model calls for no change to them on your side. If you want background on how the new model behaves differently, its migration guide covers that.